Olumide is writing a nightly export of every dream in his company's workspace. He guessed that he could send `page=2`, `page=3` and so on, counting upward until the results ran out.

The Claude API's beta List Dreams endpoint, `GET /v1/dreams`, pages by cursor instead of by number. The first request omits `page` entirely. Each response carries a `next_page` value, and that string is what goes into `page` on the following request. When `next_page` comes back `null`, the export has reached the last page and the loop can stop.

```bash
curl -G https://api.anthropic.com/v1/dreams \
    --data-urlencode "page=$NEXT_PAGE" \
    -H 'anthropic-version: 2026-10-21' \
    -H 'anthropic-beta: dreaming-2026-04-21' \
    -H "Authorization: Bearer $ANTHROPIC_API_KEY"
```

Here `$NEXT_PAGE` holds the `next_page` string from the previous response.